**Reference sheet: categories and providers of Claude Compliance API integrations**

The Claude Compliance API underlies the integrations that link Claude with security and compliance tools.

**Size of the program.** Anthropic announced 28 integrations on May 21, 2026. An update to that announcement reported that the program had grown to over 100 security and compliance partner integrations, and it named the Help Center as the place to find the full list.

**Categories.** The integrations span these areas:

- DLP (data loss prevention)
- SASE (secure access service edge)
- Data security
- SIEM (security information and event management) and security operations
- Identity
- eDiscovery
- AI security posture management
- AI observability and telemetry infrastructure

**Selected providers.** The names below are a subset of the providers with integrations. They are grouped alphabetically, not by category.

- **B to C:** BigID, Cato Networks, Check Point, Cloudflare, Cribl, CrowdStrike, Cyberhaven, Cyera
- **D to I:** Datadog, Elastic, Forcepoint, Fortinet, IBM Guardium
- **M to P:** Microsoft Purview, Mimecast, Netskope, Okta, Palo Alto Networks, Proofpoint
- **R to S:** RelativityOne, Rubrik, SailPoint, SentinelOne, Smarsh, Snyk, Splunk, Sumo Logic
- **T to Z:** Tenable, Trellix, Vanta, Varonis, Wiz, Zscaler

Because this selection covers only part of a program with over 100 integrations, a provider that is missing here may still have one, and the Help Center list is the place to check.